Two Claude Enterprise organizations under the same parent work with a common set of groups, because ownership of groups rests with the parent organization. A parent organization is the one that an organization normally belongs to, and it can hold several linked organizations. An Enterprise Admin API key that reads or edits groups is thus acting on objects shared among them, through the scopes `read:rbac_groups` and `write:rbac_groups`.